**Q: We'd like to pull payroll reports out of Remote as spreadsheets. My understanding is that the Remote.com plugin for Claude can do that for employers. Correct?**

Correct. The Remote.com plugin includes a skill called remote-reporting, which creates and downloads reports via tools for employers. Payroll reports are among the requests it is meant for, along with exporting report data and downloads in CSV, XLS or XLSX format. Questions about the reporting library or the report builder also belong to this skill. Keep the audience in mind: remote-reporting is described as being for employers, whereas the plugin's remote-payroll-and-payslips skill, which views payslips and salary history, is for both employees and employers.